**Following a streamed Claude message from start to finish**

Code that reads Claude's raw streaming events sees a message open, then a block of content open, then several chunks of text, and finally the closing signals. Each stage has a name. The opening pair is MessageStart followed by ContentBlockStart. The text arrives in repeated ContentBlockDelta events. After the last chunk come ContentBlockStop, then MessageDelta, and last of all MessageStop. These are the event types Claude sends, in that sequence, when streaming is turned on for a request.